Eight exclusions against ten MUST requirements should draw a sponsor's attention when a Model Context Protocol (MCP) SEP approaches `Final`. An exclusion is a requirement recorded with a reason in place of a conformance check. If the tracking issues explain the difficulty, the proposal is simply hard to test. If the author of the tests quit too soon, pushing back is the sponsor's job. The signal can be read directly from the traceability file (`sep-NNNN.yaml`) defined by SEP-2484, the Process SEP created on 2026-03-27.